# How to prepare device policy for Claude Desktop v5.11492.0

These steps follow the changes that shipped in Claude Desktop v5.11492.0 on 2026-11-12.

1. **Export templates.** Use Developer > Export Configuration Template, new in this release. It produces policy templates in ADMX and Profile Manifest formats for standard Claude Desktop settings, third-party inference settings, or both.

2. **List sites that need a client certificate.** This change was marked breaking. Unless device management names a site in `builtinBrowserClientCertificateHosts`, the built-in browser and preview panes send it no client certificate, and a site that demands one won't load there. Use `*` if your proxy requests a certificate for every site.

3. **Reread your `ask` rules.** In `builtinToolPolicy`, `ask` rules that carry arguments, such as `Bash(curl *)` in Code or `Read(~/.ssh/**)`, began showing the approval prompt on devices that have their own Claude Code managed settings. The exception is a device whose settings set `allowManagedPermissionRulesOnly`.

4. **Plan macOS update timing.** Automatic restarts for updates were changed to wait up to 72 hours while the keychain is locked. Restarts timed by `autoUpdaterEnforcementHours` or `installedUpdateEnforcementHours` are not held back by a locked keychain.

5. **Check `cleanupPeriodDays`.** A value in Claude Code's managed settings on the computer started to count when two things are true: server-managed settings set none, and the person's own value, 30 days by default, isn't shorter. Third-party deployments can skip this step, since the change did not reach them.